A product manager at a device maker is writing a board update and would like to say that the study protocol is final and cleared to go. It was generated with the clinical-trial-protocol skill from the healthcare plugin in Anthropic's anthropics/healthcare repository, and the skill's completion summary rules that wording out. It states that the protocol does not constitute regulatory approval or authorization, medical or clinical advice, a final study protocol, or a guarantee of regulatory success. The summary also says that professional consultation with regulatory affairs specialists, clinical trial experts and biostatisticians is "STRONGLY RECOMMENDED" before proceeding with clinical study planning. The accurate description for the update is a draft for planning and discussion, which can be shared with clinical experts and regulatory affairs for review.